During live matches, a sports app asks Claude for short play-by-play summaries, and fans complain that an occasional summary shows up long after the play. The developer's eval results look fine: even the slowest `latency_s` values are modest. The app's logs, however, show some requests failing and being retried.

The gap can come from what the field measures. In the eval runner scaffold used for hill-climbing on a Claude-powered app, `latency_s` leaves out retry waits and failed attempts. A task that failed, waited and then succeeded quickly can look fast in the results although the fan sat through all of it.

When retries may be part of the slow tail, meaning the slowest share of requests, record the retry waits and failed attempts separately alongside `latency_s`. The developer can then see whether the late summaries come from slow calls or from time lost to retrying.